**Smaller changes without lower task success**

Cutting unrequested code from an agent's commits need not reduce how often the task succeeds. Tell the model that old bugs, slow code paths and unmentioned behavior belong in its summary as follow-ups, with one exception: a fix the requested behavior cannot work without. Anthropic's scope instruction for Claude Fable 5.1 does this, and it substantially lowers extra additions and committed tests with no measurable effect on success. Its last line guards against under-delivery:

```text
This is about extras only: implement every behavior the task asks for, completely.
```